An IT administrator had deployed managed settings with `allowUnsandboxedCommands: false` and assumed that any extension Claude wrote for itself during a session would wait for a person's approval. Then a developer reported that one had switched on with no question asked. These extensions are mods, and the behavior dates from Claude Code 2.1.321 (November 9, 2026). That release changed mods that Claude writes so that they turn on without asking in auto mode and bypass mode. This holds even when managed settings include `allowUnsandboxedCommands: false` or `allowManagedDomainsOnly`, so neither setting brings the question back in those two modes. The same release treated `dontAsk` mode in the opposite way: there, mods that Claude writes do not load. The administrator should look at which permission mode the developer's session was using to explain what happened.